Choosing a model is the last open item for a theater ticketing assistant. Claude has to script seat availability checks across many shows through one tool, and the developer needs a shortlist of models able to do it.

Calling tools from Claude's own code in a code execution container is programmatic tool calling. These models support it:

- `claude-fable-5-2`, `claude-fable-5-1`, `claude-fable-5`
- `claude-mythos-5-2`, `claude-mythos-5-1`, `claude-mythos-5`, `claude-mythos-preview`
- `claude-opus-5-6`, `claude-opus-5-5`, `claude-opus-5`, `claude-opus-4-8`, `claude-opus-4-7`, `claude-opus-4-6`, `claude-opus-4-5-20251101`
- `claude-sonnet-5-6`, `claude-sonnet-5-5`, `claude-sonnet-5`, `claude-sonnet-4-6`
- `claude-haiku-5-5`

Claude Haiku 4.5 is the trap. It accepts the required code execution tool versions, `code_execution_20260120` and later, yet it does not support programmatic tool calling. If the ticketing team wants a Haiku model, the one on the list is `claude-haiku-5-5`.